**Troubleshooting: Claude Tag replies too often without being tagged**

**Symptom.** Claude, added to a channel through Claude Tag, is posting untagged replies (replies sent without an @-mention) and the channel has become noisy.

**Check the channel's scope.** Untagged replies are useful when a channel is about one job, because that focus is how Claude tells its own work apart from messages to leave alone.

**First fix: give more specific guidance.** Try this before switching anything off:

```
@Claude answer questions about our decisions and the work we're doing. Skip scheduling.
```

A message like this refines what Claude responds to through the channel's notes.

**If the noise is in one thread only.** Send the following inside that thread:

```
@Claude only respond when I @-mention you.
```

Typing `!mute` in the thread also quiets that thread and no other. Use `!unmute` to reverse `!mute`.

**If the whole channel should go back to tagged replies.** Send:

```
@Claude only respond when someone @-mentions you.
```

This changes the channel's **Respond automatically** setting for everyone in the channel, not just for the sender, and Claude confirms the change. The same setting can be found in the channel's settings.

**If you cannot change the setting.** Some organizations limit who can change a channel's settings. In that case, ask whoever manages Claude Tag for the channel.

**Watch the wording.** The thread message says "when I @-mention you" and is sent in the thread, while the channel-wide message says "when someone @-mentions you."